**Questions from an iOS team adding elicitation to an MCP client**

Elicitation is the Model Context Protocol (MCP) feature through which a server requests information from the user by way of the client. Form mode gathers structured data, and URL mode directs the user to an external page. The answers below follow the 2026-07-28 specification.

*Can we load a URL mode page in WkWebView?*
No. The client MUST open the address in a secure manner that gives neither the client nor the LLM a way to inspect the content or the user's inputs. On iOS, WkWebView is named as unsuitable, and SFSafariViewController is named as suitable.

*Our text views turn web addresses into tappable links automatically. Is that acceptable in elicitation dialogs?*
It goes against a recommendation. URLs SHOULD NOT be rendered as clickable in elicitation fields, apart from the `url` field of a URL mode request. That field still requires showing the full address, getting explicit consent and opening it safely. Servers, for their part, SHOULD NOT put links intended for clicking into form mode fields.

*Several servers are connected at once. Does the dialog have to say which one is asking?*
Yes. A clear indication of the requesting server is a MUST. The dialog SHOULD also convey what information is wanted and the reason for the request.

*What control does the user get?*
Clients SHOULD implement user approval controls, and they SHOULD allow an elicitation request to be declined at any time. An explicit refusal is reported with `action: "decline"`, while a dialog dismissed without a choice is reported with `action: "cancel"`.